**Worked Example: From Earnings Transcript to Client Email with Claude**

This sequence follows a hypothetical analyst through tools described in Anthropic's guide "Claude for the financial industry."

**Step 1: Read and test the idea.** The analyst opens Claude Chat, the web and desktop app at Claude.ai, a chat interface for drafting, research and analysis that also runs on mobile. She asks for a summary of an earnings transcript and then pressure-tests her thesis before the memo goes to the committee. Both tasks are Anthropic's own examples for Chat, which it says is often where a new user begins.

**Step 2: Reach outside data.** An MCP connector gives Claude access to a specific data source over the Model Context Protocol. For market and company data, Anthropic lists Daloopa, FactSet, Fiscal.ai, LSEG, MSCI, Morningstar, PitchBook, S&P Capital IQ and FMP as connectors relevant to financial services firms. For credit and risk data, it lists Dun & Bradstreet, Moody's and Verisk.

**Step 3: Find internal material.** Claude reaches Microsoft 365 in two ways, and one of them is the Microsoft 365 connector. It lets Claude search and analyze content in Outlook, Teams, SharePoint and OneDrive, and it works from chat, Claude Cowork or the add-ins.

**Step 4: Update the model.** The other way is the set of add-ins from the Microsoft Marketplace, which place Claude inside Outlook, Excel, PowerPoint and Word. In Excel, the analyst updates her financial model and has it explained with cell-level citations.

**Step 5: Present the result.** Context carries across the Microsoft 365 suite, so the Excel model can become a slide or a client email without the analyst rebuilding anything.